The task queue behind an event-staffing app sometimes delivers the same message twice, and its developer is about to build a table that remembers which memory rebuilds were already stopped or filed away.

For plain repeats, the table is unnecessary. These rebuilds are dreams, Claude Managed Agents jobs in research preview on the Claude API that produce a reorganized memory store. Canceling a dream that is already `canceled` is an idempotent no-op: the second call changes nothing. Archiving one that is already archived is likewise a no-op. In the Python SDK, a duplicate message can safely run these again:

```python
client.beta.dreams.cancel(dream.id)   # no-op if already canceled
client.beta.dreams.archive(dream.id)  # no-op if already archived
```

One case still needs handling. If the dream reached `completed` or `failed` before the cancel arrived, the cancel returns 400, so the worker should expect that response for a job that finished first.